**Sensitivity table dimensions in lbo-model**

Anthropic's lbo-model skill, from the model-builder agent plugin in the anthropics/financial-services GitHub repository, requires odd dimensions for the sensitivity tables in a leveraged buyout (LBO) model. These tables show a return output across varying row and column assumptions. The skill calls for 5×5 or 7×7 and rules out 4×4 and 6×6, because odd dimensions guarantee a true center cell. That cell is the base case, and it is highlighted with medium-blue fill (`#BDD7EE`) and bold font.